**`plugins` input on claude-code-action: what goes after the @? The repo name from the marketplace URL?**

No, it is the marketplace's name as declared in the marketplace's own manifest. The Claude Code GitHub Action expects the `plugins` input in the form `plugin-name@marketplace-name`, and the repository URL is not where that second part comes from. The URL belongs in the separate `plugin_marketplaces` input.

```yaml
plugin_marketplaces: "https://github.com/anthropics/claude-plugins-official.git"
plugins: "code-review@claude-plugins-official"
```

In this example the manifest name and the repository name happen to read the same, `claude-plugins-official`, which makes the mistake easy to make. For any other marketplace, look up the name in its manifest before filling in `plugins`.